**Q: If I wanted to add visual diffing to the Verifiable React sample, I'd have to go through and modify every component to support it, wouldn't I?**

You would not. In Verifiable React, the Vite + React todo app in Anthropic's anthropics/cwc-workshops repository, verifiers are independent of components. A verifier is a pluggable checker that inspects a mounted unit and returns structured results, and the existing ones live in `src/verify/verifiers/`.

Because of that separation, adding a new kind of verification takes two steps: add a file and register it. No component changes are needed. The README names visual diff, a perf budget and i18n as examples of verification that could be added this way, alongside the four included verifiers: `schema`, `invariants`, `dom-contract` and `a11y`.